**`max_tokens` under threshold compaction**

`max_tokens` has a second job on Claude API requests that enable threshold compaction, the beta feature that summarizes older context at a token trigger. Besides limiting the reply, it caps the length of the summary written into the `compaction` block. Choose a value with room for a long summary. Anthropic's Python examples set 16000:

```python
response = client.beta.messages.create(
    betas=["compact-2026-01-12"],
    model="claude-opus-5-6",
    # Also caps the summary, so leave room for a long one
    max_tokens=16000,
    messages=messages,
    context_management={"edits": [{"type": "compact_20260112"}]},
)
```